# Code review: handling tool calls with the Anthropic Rust SDK

A pull request adds a weather tool to a service built on the Anthropic Rust SDK (beta). `GetWeather` is a struct with a `city: String` field that derives `serde::Deserialize` and `schemars::JsonSchema`, and the tool is already attached to `params`. The submitted code:

```rust
let reply = client.messages().create(&params).await?;
println!("{}", reply.text());
```

**Comment 1: tool calls go unanswered.** When `reply.stop_reason` is `Some(StopReason::ToolUse)`, Claude is waiting for results. Use a `while` loop on that condition so that calls keep being answered until Claude is done.

**Comment 2: use the typed helpers.** Iterate with `reply.tool_uses()`, get the arguments as a Rust value with `call.parse_input()?`, and build each response with `call.result(...)`. Gather them all, then append the reply followed by a user message containing the results.

```rust
let mut reply = client.messages().create(&params).await?;
while reply.stop_reason == Some(StopReason::ToolUse) {
    let results = reply
        .tool_uses()
        .map(|call| {
            let GetWeather { city } = call.parse_input()?;
            Ok(call.result(format!("It's sunny in {city}")))
        })
        .collect::<anthropic::Result<Vec<_>>>()?;
    params = params
        .add_message(reply)
        .add_message(MessageParam::user(results));
    reply = client.messages().create(&params).await?;
}
```

Declare `params` with `let mut`, since the loop reassigns it.

**Comment 3: decide what a rate limit should do.** Failed calls produce a `CallError`, and the `?` operator passes it upward. Errors sent by the API use the `CallError::Api` variant. If this service should report rate limits separately, match the call's result with this arm:

```rust
Err(CallError::Api(error)) if error.kind() == ApiErrorKind::RateLimit => {
    eprintln!("Rate limited: {error}");
}
```